Admin API user management is divided between two pairs of scopes (permissions) on an Enterprise Admin API key. The pair `read:members` and `write:members` deals with members, invites, and roles. The pair `read:rbac_groups` and `write:rbac_groups` deals with groups. Two reads are easy to misplace: roles and their permissions are read with `read:members`, whereas the members of a group are read with `read:rbac_groups`.